A warehouse inventory assistant logs failures from the Claude Messages API and groups them by status code and error type. Some 429s come during steady heavy load and others right after a shift change, yet the log shows them all as `rate_limit_error`. The developer can't tell whether the causes differ.

Status and type can't separate them. A ramp limit, which caps how fast an organization's token usage on a model can grow, returns a 429 with the same `rate_limit_error` type as an ordinary rate limit. The distinguishing field on the Messages API is `error.details.error_code`, which is `ramp_limit_exceeded` for a ramp limit error.

The developer adds that field to the log and branches on it. When the value is `ramp_limit_exceeded`, the assistant waits at least the `retry-after` seconds, holds traffic where requests succeed, and then increases it gradually.